Looking at any lever in a Claude API cost report, a reader can ask whether it risks quality, how much it could save at most, and where that number came from. The shortlist table from `/claude-api cost-optimize` answers each in a column. Free win or tradeoff goes under `Type`. The upper figure, stated in the unit tier that the data supports, goes under `Savings ceiling`. Its origin, whether measured, usage logs or a code estimate, goes under `Data source`.